**XSS, code execution, supply chain, configuration and logic risks**

Reflected, stored and DOM-based cross-site scripting (XSS) all appear among the vulnerability types that Anthropic's README claims for its pull request reviewer. So do RCE via deserialization, pickle injection and eval injection, filed as code execution. Vulnerable dependencies and typosquatting risks are filed as supply chain, while insecure defaults, missing security headers and permissive CORS count as configuration security. Race conditions and time-of-check-time-of-use (TOCTOU) issues are classed as business logic flaws. The reviewer in question is the claude-code-security-review GitHub Action.